**Once the cap is hit, does it free up on a rolling 30-day window, or at the customer's local midnight?**

It's neither. When the spend cap that a customer set for your Linked billing app (a beta feature of Claude Platform) refuses requests, the refusals last until 00:00 UTC on the first day of the next month. An app blocked on March 28 stays blocked until 00:00 UTC on April 1, whatever the customer's time zone.

The customer can end the wait sooner. An Admin or Billing member can raise or remove the cap on the Linked platforms page in their Claude Console. Allow about a minute for the change to apply. If they remove the cap and have a default cap, your app falls under that default.